Counting how many pages an agent fetched is not currently possible from the usage snapshot of a Claude Managed Agents session. The counter exists, but it always reads 0 and is informational, since web fetch is not a metered activity. Web search has a counter of its own right beside it. The two are named `web_fetch_requests` and `web_search_requests`, and both sit under `server_tool_use` in the `session.usage` event.